**I thought streaming in the Claude Agent SDK only covered text, and tool calls always arrived in one piece. Can I watch a tool call as it's written?**

Yes. Tool calls stream incrementally once partial messages are enabled. Set `include_partial_messages=True` in Python or `includePartialMessages: true` in TypeScript, and the SDK yields raw stream events alongside the usual complete messages. From those events you can track when a tool starts, receive its input as it's generated, and see when the call completes.

```python
from claude_agent_sdk import ClaudeAgentOptions

options = ClaudeAgentOptions(
    include_partial_messages=True,
    allowed_tools=["Read", "Bash"],
)
```

Without that option, you get no stream events, and a tool call reaches you as a complete `AssistantMessage` after Claude finishes generating that block.